### What access do I need before scripting Claude Tag credentials?

*I've built on the Claude API for a while and figured I could manage a Claude Tag Bundle's credentials with whatever key I normally use. Is there more to it?*

There is. The credential endpoints take an Enterprise Admin API key, so check that yours is that kind. Requests must also carry the Claude Tag API headers. The API is in beta, and its beta header value is `experimental-claude-tag-2026-10-21`. Eligibility is the other gate: the Claude Tag API is available only to Claude Enterprise organizations, so confirm that yours is one before writing code. These requirements cover all five credential operations, namely adding, listing, fetching, updating and deleting.